**Beginner question: our Claude support widget is meant for billing questions. How do I tell which category it's in?**

Test what a customer can get out of it, because Claude Platform classifies offerings as promptable or non-promptable by what end customers can do. A support assistant is non-promptable if it answers only from your help content and declines everything else. It is promptable if end customers can also have it write code or an essay.

Try asking the widget for an essay on Roman history or a short script. If it produces either one, it is promptable, whatever purpose you had in mind for it. A widget that sticks to your help content and declines all other requests is non-promptable.